`ccr_session_created` is an activity type in the Compliance API feed, which is read with `GET /v1/compliance/activities`. It records that a Claude Code session was created. A session here means one coding interaction with Claude. The activity's `session_id` string names the new session, with a value such as "cse_01HX...".

```json
{
  "type": "ccr_session_created",
  "session_id": "cse_01HX..."
}
```